**Two customers' refreshes both logged "timed out" last night. A teammate says one is recoverable and the other isn't. How can that be?**

Your teammate is right if one was a connect timeout and the other a read timeout. For a Linked billing token refresh (Claude Platform OAuth, in beta), a connect timeout means the request couldn't reach `auth.claude.com`. The refresh token wasn't sent, so you can send it again later. A read timeout means the request went out and no answer came in time. That refresh might still be running, and a refresh replaces the token it receives, so don't send that token again. Stop refreshing that customer and link them again. Log which kind of timeout occurred, because the handling depends on it.